`roles/claude.user` lets you view OpenTelemetry destinations with the API on Claude Models on Google Cloud (Anthropic managed). A destination tells the API which observability endpoint should receive spans and how to authenticate with it. The other IAM role, `roles/claude.admin`, goes further: it lets you open the Console, add destinations and change existing ones. On this platform, your IAM role is what determines these permissions.